The Claude Code Setup plugin, which scans a codebase and recommends Claude Code automations, has a Hooks category and a Subagents category among its five. Hooks are automatic actions, and the examples given are auto-format, auto-lint and blocking sensitive files. Subagents are specialized reviewers, with security, performance and accessibility named as their areas. Claude recommends the top 1-2 automations in each category for the project it has scanned.